Liam, a product manager, knows that Notion's server is what his colleagues use, so he expects a simple Connect button when he adds it from the terminal:

```bash
claude mcp add --web notion https://mcp.notion.com/mcp
```

Instead, Claude Code prints `Claude Code couldn't check the claude.ai connector directory` and gives him a link to a form.

The `--web` option adds a remote MCP (Model Context Protocol) server to a claude.ai account as a connector. Normally an address that matches a verified listing in the Anthropic Directory leads to a Connect click. When this message appears, the command continues and prints a link that opens the custom connector form, even for a server listed in the directory.

Liam follows the link, checks the name and address on the form, makes sure he trusts the server, and then adds and connects it.